Labels for the Claude sign-in button in Claude Platform OAuth (beta, subject to change) fall into two patterns, six phrases in all. Ending in "with Claude":

- Continue with Claude
- Log in with Claude
- Sign in with Claude
- Sign up with Claude

Beginning with "Link your Claude":

- Link your Claude identity
- Link your Claude account

Any one of the six may appear on the button, and the developer picks which.